# Worked example: listing a product in Anthropic's directory

A small company sells an inventory app. It runs a remote MCP server for the app and has written a plugin whose skills teach Claude how to use that server. To list the product in Anthropic's directory, the catalog of plugins and connectors inside Claude, the company makes two submissions, with the server first.

**First submission: the server.** A developer opens the developer portal at claude.ai/directory/manage, selects **Submit new**, and chooses **MCP connector** under **What would you like to submit?**. An MCP connector is one remote server that people connect to from the directory to reach an app or its data. The developer provides the server's URL, and no repository is required. The connector checklist and submit page follow.

This submission gives the company the connector's listing, where it edits the details and the authentication configuration. It also gives the company a dashboard that reports the server's health and its usage by tool. The **Usage** tab of a plugin doesn't break usage out that way.

**Second submission: the plugin.** The developer selects **Submit new** again, picks **Plugin bundle**, and works through the plugin checklist and submit page. The bundle's MCP server configuration points at the same URL that was submitted as the connector. As a result, a person who has both the plugin and the connector sees one set of inventory tools rather than two.

**Pairing.** Both submissions came from the company's own organization, and the bundle references the connector. Those two conditions let the company pair the listings.